**Q: We've been hardcoding which models handle effort settings or fast mode. Does the TypeScript Agent SDK expose that per model?**

Yes. `ModelInfo`, the type that describes an available model, includes five optional capability fields:

```typescript
supportsEffort?: boolean;
supportedEffortLevels?: ("low" | "medium" | "high" | "xhigh" | "max")[];
supportsAdaptiveThinking?: boolean;
supportsFastMode?: boolean;
supportsAutoMode?: boolean;
```

`supportsEffort` tells you whether the model supports effort levels, and `supportedEffortLevels` lists the ones it accepts. `supportsAdaptiveThinking` covers adaptive thinking, in which Claude decides when and how much to think. `supportsFastMode` and `supportsAutoMode` indicate support for fast mode and auto mode. Any of the five can be `undefined`, so your code should handle a missing value.